**Q: I'm counting every `agent.thread_message_received` event in my Claude Managed Agents stream as a subagent report. I assumed the advisor would have its own event type. Is that safe?**

Not if your coordinator has an advisor, meaning a model listed in its roster as `{"type": "advisor", "model": ...}`. In the Managed Agents beta, a consultation appears on the stream as a short-lived `anthropic.advisor` thread, and its guidance arrives as an `agent.thread_message_received` event, the same type subagent reports use. The sender's name is what separates them, so check `from_agent_name` inside your Python event loop:

```python
if ev.type == "agent.thread_message_received":
    if ev.from_agent_name == "anthropic.advisor":
        print("[advice] advisor guidance received")
    else:
        print(f"[report] {ev.from_agent_name} returned")
```

Messages from `"anthropic.advisor"` are advice, and the rest are specialists reporting in.